Three kinds of credential must stay out of a script's reach when a client follows the Claude Managed Agents (beta) TypeScript reference custom tool loop: an API key, a Claude API access token and a self-hosted worker's cloud credentials. With any of them the script can approve its own call. Where isolation is impossible, store the user's answer before sending it, and execute an `ask` call only when the stored answer permits. The exposure comes from the rule that also lets other clients or an earlier run approve and close an open prompt with an allow: the first processed `user.tool_confirmation` wins, whoever sent it.